# Forum thread: retrieval for a coding agent built on Claude

**mkovac asked:** My agent uses the Claude API and needs to search a monorepo and a wiki of plain prose. I can't find Anthropic's embedding model. What should I use?

**Accepted answer:** There is nothing to find, because Anthropic doesn't offer one. You need an outside vendor. Voyage AI by MongoDB is the provider Anthropic uses as its example, though you should assess several vendors for your own case.

With Voyage AI, the repository points to `voyage-code-4`, the latest-generation model optimized for code retrieval and agentic coding applications. Its previous generation is `voyage-code-3`.

For the wiki, `voyage-4` is optimized for general-purpose and multilingual retrieval and balances quality with efficiency. `voyage-4-lite` is optimized for latency and cost. Their predecessors are `voyage-3.5` and `voyage-3.5-lite`. All six of these models share a 32,000-token context length and dimensions of 256, 512, 1024 or 2048, with 1024 as the default.

With the `voyageai` Python package (version 0.3.7 or later for a MongoDB Atlas model API key) and `VOYAGE_API_KEY` set:

```python
import voyageai

vo = voyageai.Client()

wiki_pages = ["How we cut a release", "On-call handoff steps"]

result = vo.embed(wiki_pages, model="voyage-4", input_type="document")
print(result.embeddings[0])
```

**Follow-up from mkovac:** I also want to sort candidate files by relevance to the agent's query.

**Reply:** That is a reranker's job. Start with `rerank-3`, which has the highest accuracy and is recommended for most applications. `rerank-3-lite` is the option tuned for latency and cost. They succeed `rerank-2.5` and `rerank-2.5-lite` respectively.